**Q: Our team lives in Slack all day. Is there a ready-made example for asking a Claude agent something in a channel and having it answer right there?**

Yes. The Slack × Claude Managed Agents quickstart does this. It lives in the `managed-agents/slack` folder of the anthropics/claude-quickstarts GitHub repository. You `@mention` a Claude Managed Agent in Slack, and the agent's reply comes back in-thread. Claude Managed Agents are agents that Anthropic runs for you, with server-side sessions, sandboxed tools and an event stream that your app consumes. The quickstart supplies the bridge between Slack and such an agent: a Bun server that starts a session when the mention arrives and posts the answer to Slack once the session goes idle.